**Q: `/mcp` in Claude Code shows my tool, but Claude can't call it. The other tools on that server are fine. What should I check?**

Look at the length of the tool's full name. Run `/mcp` in the session and select the tool; the full name has a form like `mcp__<server>__<tool>`, so the server's name counts along with the tool's. If it exceeds 128 characters, Claude Code doesn't include the tool among those it sends to Claude.

The omission is deliberate. The Claude API rejects any request containing a tool with a name that long, and dropping the one tool lets the server's remaining tools keep working. Shorten the full name to 128 characters or fewer.